**I just took over a GoHighLevel location and honestly have no idea what's running in it. Is there something in the Workflow Builder for GoHighLevel plugin that walks me through it?**

The explain-automations skill covers that. As the plugin's listing in the Claude marketplace describes it, the skill does two things: it lists the workflows and automations in a GoHighLevel location, and it explains in plain words what one of them does, step by step. Its description says to use it when someone asks what automations or workflows they have. With Workflow Builder for GoHighLevel you could ask for the list first, then pick one workflow and ask for the step-by-step explanation.